Building a support console, Rahul needs two controls for the moment when an outside tool asks the signed-in agent operator for consent: one to answer, and one to give up.

With Claude Managed Agents (beta) on Amazon Bedrock, that moment arrives on the session event stream as `agent.mcp_elicitation`, an MCP server's request for a person to act before a tool call can finish. It occurs only on sessions that a person created and whose agent names a gateway taking the person's token. Rahul's console shows the request to the person and then sends a `user.mcp_elicitation_response` event. The tool call waits until that answer comes or until a `user.interrupt` reaches the thread.

The give-up control can send `user.interrupt`, which ends the tool call with an error result. The service applies no answer after that interrupt, so the console should disable the answer control once the interrupt goes out.